To see a PHP application's Claude API calls in its traces, you need a span for every request that goes out. The Anthropic PHP SDK emits those spans itself, one for each request it sends, when the application has registered an OpenTelemetry tracer provider. Registering that provider is what brings the SDK's OpenTelemetry tracing into play.